**Q: Where are the Claude code samples?**

In the Claude Cookbook, at https://platform.claude.com/cookbook. The Cookbook is the Claude Platform learning resource that provides replicable code samples and implementations, meaning code you can reproduce in your own work.

Two neighboring resources are easy to confuse with it. Claude Quickstarts, at https://github.com/anthropics/claude-quickstarts, are deployable applications built with the Claude API. Anthropic's Courses, at https://academy.claude.com/courses, are step-by-step lessons on building with Claude. When the thing you need is a code sample or an implementation to replicate, the Claude Cookbook is the one to open.